Midway through a task, Yuki sends her Claude Code session to the background so she can work elsewhere. She launched it with custom tool servers, a settings file and a backup model, and she needs those to survive the handoff.

Claude Code 2.1.143 made `/bg` preserve `--mcp-config`, `--settings`, `--add-dir`, `--plugin-dir` and `--strict-mcp-config`, so backgrounded sessions keep their MCP servers and settings across respawn. Both `/bg` and detaching with `←` also began preserving `--fallback-model`, which lets a backgrounded worker degrade to the fallback model on overload instead of hard-failing. The same two routes preserve `--allow-dangerously-skip-permissions`, so the forked worker keeps bypass-permissions available in its Shift+Tab cycle. On 2.1.143 or later, Yuki types `/bg` and these launch options carry over.